A revenue operations manager at a logistics firm knows her ten happiest customers by heart. She wants more companies like them, a sense of whom to approach first, and a way to keep the results for a later campaign.

Each step has a match in the ZoomInfo connector for Claude. It finds lookalikes of a user's best customers, meaning companies or people that resemble them. It gives ML-ranked contact recommendations, which are suggestions ordered by machine learning, tuned to one of three motions: prospecting, deal acceleration or renewal. Since she is after new business, prospecting is the fit. Finally, the connector can save any result set as an audience in ZoomInfo for activation, so her list stays available there. Related tools in the listing include `find_similar_companies`, `find_similar_contacts` and `get_recommended_contacts`.